**Five mistaken beliefs about `drop_block_probe.py`**

The Python script `drop_block_probe.py` measures preserved thinking, the check on models such as Claude Fable 5.2 and Claude Opus 5.5 that compares a `thinking` block's `signature` with the conversation sent back to the Claude API. Its self-test replays one minted block twice, once unedited and once with the first user message changed.

**"It works on any platform that serves Claude."** The probe is first-party only and talks to `/v1/messages`. Captures from Amazon Bedrock or Google Cloud Vertex AI are beyond its reach. There, use the account's own client and inspect `input_transformations` in the responses.

**"With both credentials exported, the API key is used."** When `ANTHROPIC_API_KEY` and `ANTHROPIC_AUTH_TOKEN` are both set, only the token is sent, as a bearer token. The key goes out as `x-api-key` when it is the one that is set.

**"I must pass the thinking-binding beta myself."** The probe always includes `thinking-binding-controls-2026-08-01`, so the plain command suffices on the Claude API. The `--beta <value>` flag is for the other betas that production requests carry.

**"If the check isn't running, a gateway is to blame."** A gateway is one candidate. A wrong model id, a platform without the thinking-binding controls, a missing beta header and a misspelled field all lead to the same result.

**"Any drop proves the setup is good."** Only the edited replay should drop a block. A drop on the unedited replay means that a proxy, SDK middleware, serializer or similar piece in the probe's path is already altering the history. Stop there and record it as the first finding.